# Memo: why the staff handbook citations must get shorter

**To:** assistant team
**About:** `search_result` packaging for the Claude Messages API (Python SDK, `claude-opus-5-6`)

Our assistant sends the handbook as a pre-fetched `search_result` and looks up shift schedules through a custom tool. The request structure is correct and stays unchanged:

```python
from anthropic.types import (
    SearchResultBlockParam, TextBlockParam,
    ToolResultBlockParam, ToolUseBlockParam,
)

response = client.messages.create(
    model="claude-opus-5-6",
    max_tokens=1024,
    tools=[knowledge_base_tool],
    messages=[
        {"role": "user", "content": [handbook, question]},
        {"role": "assistant", "content": [lookup_call]},
        {"role": "user", "content": [lookup_result]},
    ],
)
```

Here `client` is an `Anthropic()` instance and `knowledge_base_tool` is the tool definition. `handbook` is a `SearchResultBlockParam`, `question` is a `TextBlockParam`, `lookup_call` is a `ToolUseBlockParam`, and `lookup_result` is a `ToolResultBlockParam` that wraps a second `SearchResultBlockParam`.

**The defect.** `handbook` has one text block in its `content`. With that layout, any citation of the handbook returns its full text in `cited_text`, whether the claim concerns holidays or parking.

**The cause.** Citations cover whole text blocks. Claude does not cite a fragment within a block, so the boundaries are the ones we draw when we assemble `content`.

**The change.** Give each policy its own block:

```python
handbook = SearchResultBlockParam(
    type="search_result",
    source="https://example.com/handbook",
    title="Staff Handbook",
    content=[
        TextBlockParam(type="text", text="Holidays: Request leave two weeks ahead."),
        TextBlockParam(type="text", text="Parking: Staff use the north lot."),
    ],
    citations={"enabled": True},
)
```

Apply the same treatment to the tool-returned result, and keep citations enabled on both, since mixed settings cause an error.

**Precedent.** Colleagues who have worked with custom content documents in the Citations feature will recognize the rule. Both features let the developer's blocks define citation boundaries, and both refer to those blocks by index.